One type argument tells the Claude C# SDK what shape Claude's JSON answer should take. The SDK reads the class or record you name, derives and transforms a JSON schema from it, and turns each text block of the reply into an instance of the same type. This is the C# route to structured outputs, and the method that accepts the type argument is the generic `Create<T>()` overload.

```csharp
var response = await client.Messages.Create<ContactInfo>(new MessageCreateParams
{
    Model = Model.ClaudeOpus5_6,
    MaxTokens = 1024,
    Messages = [new UserMessageParam { Content = "Extract: John Smith, john@example.com" }],
});

public record ContactInfo
{
    public string Name { get; set; } = "";
    public string Email { get; set; } = "";
}
```